**One request, a tool call, no answer. Bug?**

*Python SDK, `claude-opus-5-6`, one tool defined. Asked about stock. Got a `tool_use` block and the script exited.*

That is expected. A single Claude API request ends at the first tool call, and your program has to run the tool and send back the result. Wrap the request in a loop that exits once `stop_reason` is anything other than `"tool_use"`. Here `send()` is your function that calls `client.messages.create` with `messages`, and `RECORDS` is a dict of data:

```python
while True:
    response = send()
    messages.append({"role": "assistant", "content": response.content})
    if response.stop_reason != "tool_use":
        break
    results = [
        {
            "type": "tool_result",
            "tool_use_id": block.id,
            "content": RECORDS.get(str(block.input["id"]), "Not found"),
        }
        for block in response.content
        if block.type == "tool_use"
    ]
    messages.append({"role": "user", "content": results})
```